**Do Claude Science projects survive removing the app?**

Projects, artifacts and conversation history remain on disk after the Claude Science desktop app is removed, because they live in a data folder that the removal keeps. They disappear when you delete that folder or, on Windows, when you run `claude-science uninstall --purge`. The application itself can't be fetched again: downloads of the closed app are no longer offered, even for reinstalling. Keeping the data while dropping the program is what an ordinary uninstall does.